**Q: First thing Claude is told to do in the TRES cost basis workflow?**

A: Authenticate and confirm the organization. Step 1 of the tres-cost-basis skill, part of the TRES Finance plugin for Claude Code, tells Claude to call `get_viewer` with no arguments. Like all of the skill's calls, it goes through the `user-tres-finance` MCP server, which is the TRES Finance MCP connector. The instructions then have Claude confirm the organization name with the user if there is any ambiguity about it. This step precedes the other two in the workflow, which are checking that a cost basis strategy is defined and running the calculation.